A teammate told Hana that Claude Code spots type errors on its own after each edit. She tried it on her Rust project and saw nothing of the kind, neither on her laptop nor in a cloud session.

The behavior her teammate described comes from the LSP tool, which gets code intelligence from a running language server. Claude Code leaves that tool inactive until a code intelligence plugin for the language is installed. Setup has two parts: Claude Code reads the language server's configuration from the plugin, and Hana installs the server binary herself.

On her laptop, the plugin plus the binary are what she needs. The cloud session is a different case. Claude Code doesn't start plugin language servers in cloud sessions, so the LSP tool remains inactive there.